`Anthropic::Streaming::InputJsonEvent` is the event class that carries tool input during streaming in the Claude API Ruby SDK. On a new stream created by `client.messages.stream` with `tools:`, the input for a tool call arrives as fragments, and each such event exposes its fragment through `partial_json`. The events come from `stream.each`, mixed with other events, so the loop tests the class first.

```ruby
stream.each do |event|
  print(event.partial_json) if event.is_a?(Anthropic::Streaming::InputJsonEvent)
end
```